A family-history website transcribes old letters with Claude, and its developer is registering Okta with Anthropic. She has typed the bare company domain, `https://acme.okta.com`, and suspects that something is missing from the end.

It is. In Workload Identity Federation, which exchanges an Okta JWT for a short-lived Claude API access token, the federation issuer is the record of the server that issues the tokens. Its `issuer_url` is the URL of the Okta custom authorization server: `https://<your-domain>.okta.com/oauth2/<auth-server-id>`. With Okta's built-in default server, the path is `/oauth2/default`.

An example issuer body looks like this:

```json
{
  "name": "okta-prod",
  "issuer_url": "https://acme.okta.com/oauth2/aus1a2b3c4d5e6f7g8h9",
  "jwks": { "type": "discovery" }
}
```

She substitutes her own domain and server ID, then enters the values in the Claude Console wizard or sends them to the Admin API.